**Tracking a long-running control request in the TypeScript Agent SDK**

After your client sends a control request that runs for a long time, the TypeScript Agent SDK, from v0.3.203 onward, can report how it is going. The report carries a `status` of either `"started"` or `"api_retry"`, and you connect it to your own request through its `request_id`. To find these reports among a query's messages, look for `type: "system"` combined with the subtype `"control_request_progress"`. The TypeScript type for such a report is `SDKControlRequestProgressMessage`.

```typescript
if (message.type === "system" && message.subtype === "control_request_progress") {
  if (message.status === "api_retry") console.log("retry for", message.request_id);
}
```